The design rules of the Sentry autofix quickstart (anthropics/claude-quickstarts) set two limits on the host, the Node server that answers the Managed Agents agent's custom tool calls such as `open_pull_request`. First, host-side tools decide the repository, the base branch and the issue link, and they never take those values from tool input. Second, the host logs tool names and never tool inputs, because the inputs are derived from production error data.